Some work belongs to one person and nobody else on the team has a use for it. In Claude Tag, that kind of request goes to Claude in a direct message (DM), just as it would with a human teammate. The trade-off is reach: both the answer and any corrections Claude saves remain with the person who asked, so they help no one else.